A Claude user who wants to check Mermaid diagram syntax and see the rendered result can find a plugin for that purpose in the Claude marketplace. Its listing describes three jobs: validating the Mermaid syntax, rendering each diagram as high-quality SVG, and showing the output instantly in an interactive UI that supports previewing, zooming and real-time iteration. The plugin described this way is named Mermaid Chart.